**Decision Guide: Does the Introhive MCP Server Match Your Firm's Needs?**

A team considering the Introhive MCP Server for use with Claude can check its situation against what Introhive states in its Claude marketplace listing. Three questions cover most of the ground.

**What kind of organization are you?** Introhive built this server specifically for professional services firms. An organization of that type is the audience the listing addresses.

**Whose relationships do you want Claude to see?** Introhive says the server gives Claude access, in real time, to the collective relationship network of the firm. The fit is closest when the questions concern the firm's relationships taken together.

**Is your task among those Introhive names?** The listing names four things Claude can do with the server inside a team's everyday workflow, and adds "and more" without spelling out the rest.

| If the team needs to know or produce | Introhive says Claude can |
|---|---|
| A colleague with a connection to an important prospect | Identify who knows a key prospect |
| The accounts that are at risk | Pinpoint at-risk accounts |
| Signs of an opening to cross-sell | Surface cross-sell signals |
| A brief for a meeting | Generate meeting briefs |

One detail matters to anyone reviewing the tool list before adding the server. The four tasks do not appear as four separate tools. The listing shows exactly one tool, `ask_introhive`.

The capabilities in the table are Introhive's descriptions of its own product. A task outside the four is not specifically named in the listing.